"Exists (ID: XXXXX)" is the status that the `tres-wallets-upload` skill, part of the TRES Finance plugin for Claude Code, gives to a submitted wallet that Tres already holds. Claude marks such a row as a ⚠️ warning, in yellow, and not as an error. The skill's reason is that the TRES API will update the existing wallet rather than create a duplicate. A sample preview row shows the label with a concrete value: `⚠️ Exists (ID: 12345)`.